An app that has its own rendering pipeline, whether D3D11, OpenGL, Vulkan or GDI, can draw Zoom meeting participants itself on Windows. It needs decoded pixels, and the Zoom Meeting SDK supplies them per participant as `YUVRawDataI420*` frames containing the Y, U and V planes, accompanied by width, height and rotation metadata. Decoding stays inside the SDK; the frames reach the app through `IZoomSDKRendererDelegate::onRawDataFrameReceived`. In the Meeting SDK (Windows) skill of the partner-built Zoom plugin, this is the self-rendered approach, built on `IZoomSDKRenderer` and raw data.